The owner of a small stamping company has three quote requests on his desk: one for a general industrial part, one for an aircraft part and one for a car part. Each says his company must be registered to a standard, and he wants to know which standard goes with which kind of work.

In the Claude for Manufacturing plugin, the supplier-quote-request skill covers this in its list of quality clauses, the requirements a supplier must meet to be allowed to ship a part. The certification clause obliges the supplier to hold a current registration to the applicable standard. ISO 9001 is the general standard, AS9100 is the aerospace one and IATF 16949 is the automotive one. By that mapping, the aircraft part points to AS9100 and the car part to IATF 16949, and the registration has to be current in each case.